**Before I confirm "no PHI" to get Enterprise Frontier Safeguards for our Claude organization, what am I giving up?**

You give up HIPAA readiness for that organization. When your company confirms that an organization doesn't process protected health information (PHI) in order to get Enterprise Frontier Safeguards (EFS), Anthropic records the confirmation. With that record in place, the organization can't turn on HIPAA readiness through either the standard or a negotiated Business Associate Agreement (BAA), and the Claude Console hides its **HIPAA compliance** card.

Workloads that process PHI then need a separate organization. Never send PHI to a workspace that uses EFS: EFS is not a HIPAA-eligible service, and your BAA doesn't cover it.